A number that appears on several slides of a pitch deck should read identically on each of them, and it should agree with the original document it came from. Computed values need checking against the formulas in the reference file `calculation-standards.md`, and years, time periods and the spelling of company and competitor names need confirming. These five items form the Data Accuracy group of the Final Quality Checklist, which Claude runs before delivery under the pitch-deck skill in Anthropic's anthropics/financial-services repository.